**Why doesn't `*.example.com` in a Claude Tag credential cover `example.com`?**

*I figured a wildcard meant "the domain and one level of subdomains." Calls to the bare domain aren't getting my credential.*

The wildcard works differently on both counts. In the `allowed_hosts` list of a Bundle credential in the Claude Tag API (beta, Claude Enterprise organizations only), `*.example.com` matches every host under `example.com` at any depth. That includes `api.example.com` and deeper names such as `eu.api.example.com`. It leaves out `example.com` itself.

An entry without a wildcard is exact: `api.example.com` matches that one host and nothing else. To cover the bare domain along with everything beneath it, list both entries:

```python
allowed_hosts=["example.com", "*.example.com"]
```